**Q: Which flag do I set on a tool call to make it an MCP Task in Claude Managed Agents?**

The choice isn't made on your call. The MCP server determines which calls become MCP Tasks, which are calls that can run past the usual MCP tool time limit.

Your part is to meet the requirements. In Claude Managed Agents (beta, header `managed-agents-2026-04-01`), the session must have async tools. The MCP server must support both the [MCP Tasks extension](https://modelcontextprotocol.io/extensions/tasks/overview) and protocol version `2026-07-28`. If long calls aren't running as MCP Tasks, check those three conditions, then look at how the MCP server decides which calls it runs as tasks.